`managed` is a label that Claude Code puts on a claude.ai connector, meaning an MCP (Model Context Protocol) server added in claude.ai, when your organization handles that connector's authentication in claude.ai. The label is visible in two places: the `/mcp` list and the `/plugin` manager. It has no effect on the way Claude Code connects to the connector, and your organization's tool controls are applied the same way with or without it.